**Vertex SDK 1.2.0 for TypeScript**

Version 1.2.0 of the Vertex SDK, the `packages/vertex-sdk` package in Anthropic's TypeScript SDK repository (`anthropics/anthropic-sdk-typescript`), was released on 2026-12-09. It contained one feature: support for importing `package.json` from each package. The Vertex SDK is the TypeScript package that provides Google Vertex support. Release 1.2.0 followed version 1.1.0, which came out on 2026-10-22.